Client code does not choose the ID of an outcome (a rubric-graded goal) on Claude Managed Agents (beta), since the server assigns it. After `user.define_outcome` is sent, an echo of that event arrives on the event stream. The echo includes the identifier as `outcome_id`, together with a second server-assigned value named `processed_at`.